**Q: How can I attach a description to each argument of a Claude tool when the schema comes from a Go struct?**

Use a `jsonschema_description` struct tag and reflect the struct with the `github.com/invopop/jsonschema` package. The `json` tag names the argument and the description tag explains it. The reflected schema supplies `Properties` and `Required` for the Anthropic Go SDK's `anthropic.ToolInputSchemaParam`:

```go
type GetCoordinatesInput struct {
	Location string `json:"location" jsonschema_description:"The location to look up."`
}

func GenerateSchema[T any]() anthropic.ToolInputSchemaParam {
	reflector := jsonschema.Reflector{
		AllowAdditionalProperties: false,
		DoNotReference:            true,
	}
	var v T
	schema := reflector.Reflect(v)
	return anthropic.ToolInputSchemaParam{
		Properties: schema.Properties,
		Required:   schema.Required,
	}
}

var GetCoordinatesInputSchema = GenerateSchema[GetCoordinatesInput]()
```

`GenerateSchema` is a helper in your own code. Its result goes into the `InputSchema` field of an `anthropic.ToolParam`.